An agent's tool call was paused while other calls to prebuilt tools went straight through and one was refused. In Claude Managed Agents this pattern reflects server-side judgment: the paused call was one the server could not assess, the calls that ran were judged safe, and the refused call was considered high-risk. The setting that produces this behavior is `permission_policy: {type: auto}`, known as the `auto` policy.